A backend developer who uses the Claude API from Go is tired of seeing a bad request rejected by the server. He drafts a patch so that the Anthropic SDK for Go checks the request first, fills in a missing value and strips a part he thinks is unneeded.

Under the `REVIEW.md` of anthropics/anthropic-sdk-go, his patch would be reported as Important on two counts. A client-side copy of validation that the API already does is flagged. So is code that validates, reorders, defaults or drops part of a request the caller built, which covers both his filled-in value and his stripped part.

A related rule looks at unfamiliar data: code that fails on an enum member, union variant or field that this version of the SDK does not know is also reported as Important.